One Claude Admin API workspace update can point both Sealed Safety Data and the workspace's Transcripts and Safety Cases at your own Amazon S3 bucket, with Enterprise Frontier Safeguards (beta). Anthropic checks each of the two storage fields and stops the whole request if either check fails. Not every bucket can receive Transcripts and Safety Cases, so confirm that yours can. Then reuse the ID from `safeguards_storage`, with type `external`, in the second field, `inference_data_privacy.transcripts_storage`. The Claude Console shows this setting as **Safety Case and Transcript storage**.